**Do stored credentials attach to the agent automatically?**

*I assumed that once a secret is saved in Claude Managed Agents, every session picks it up. We have many end users, so that worries me a little.*

You attach them explicitly, by naming the vault when you create a session. A vault is the Managed Agents credential store, and the setup uses the SDK's beta namespace:

1. Create the vault with `client.beta.vaults.create(...)`.
2. Add credentials with `client.beta.vaults.credentials.create(...)`.
3. Pass the vault's ID in the `vault_ids` array on session create:

```json
"vault_ids": ["vlt_..."]
```

How you divide vaults is up to your application. You can keep a separate vault for each tenant or user and pass the matching ID for that user's session, or use one shared vault across sessions.